**Worked example: a first day with Microsoft 365 write tools in Claude**

Priya's Team plan organization added the Microsoft 365 connector before November 9, 2026, and her admin has just enabled write tools, which let Claude send and change things in Microsoft 365 for her.

**Confirming the setup.** She starts with a low-risk request: "Draft an email to myself, but don't send it." The draft is created, so write tools are active.

**Sending mail.** Next she asks Claude to email a colleague a short status update. Sending an email is one of 11 tools under a default approval limit for organizations like hers, due to be removed on or after December 9, 2026, so Claude asks her to confirm. The sent email carries an attribution header marking it as agent-initiated. The other limited Outlook tools are forwarding an email, sending a draft, and setting automatic replies.

**Forwarding a file.** A request to forward a message with a spreadsheet attached is rejected. Write tools don't support attachments, whether Claude is sending, forwarding, or drafting.

**Scheduling.** Priya asks Claude to create a review meeting. Creating, changing, deleting, and responding to events are all limited tools, so she confirms again. Microsoft 365 automatically sends attendees an invitation, and it would send an update notice if Claude later changed the event. Calendar writes aren't currently tagged as agent-initiated.

**Posting in Teams.** Sending a chat message, posting in a channel, and replying in a channel complete the list of 11. Starting a new Teams chat is outside it and can be set to Always allow. Teams messages, like file writes, currently carry no tag.

Throughout the day, Priya's requests are subject to per-user limits on writes, sends, and recipients.